**Code review: listing a child organization's Plugin versions**

The bash script under review runs for a parent organization with several linked Claude Enterprise child organizations. It calls the Claude Plugins API:

```bash
# key: Admin API key with the read:plugins scope
curl "https://api.anthropic.com/v1/organizations/plugins/$PLUGIN_ID/versions?organization_id=sales-team" \
    -H 'anthropic-version: 2026-10-21' \
    -H "Authorization: Bearer $ANTHROPIC_API_KEY"
```

**Path.** Correct. List Plugin Versions is `GET /v1/organizations/plugins/{plugin_id}/versions` and returns versions from newest to oldest. Make sure that `$PLUGIN_ID` holds the `plugin_`-prefixed ID.

**Credential.** The endpoint takes an Admin API key scoped `read:plugins` or `read:org_audit`, or a Compliance Access Key scoped `read:compliance_org_data`, the last one only while the Compliance API is enabled. So `read:plugins` is valid in general, but it does not suit this job. Reading a child through `organization_id` is reserved for `read:org_audit` and `read:compliance_org_data` keys created for all of the parent's linked organizations. Please switch to one of those.

**Organization value.** `sales-team` is neither a UUID nor an `org_`-prefixed ID, so it is rejected with a 400. Use one of those two forms.

**Error handling.** With the right key, a 404 can still occur, either because the organization is not a child of the key's parent or because the Plugins API is not available there. The API is unavailable to Claude Platform (Claude Console) organizations and to those with HIPAA readiness enabled.

**Pagination.** The script fetches one page and stops. It should read `next_page`, which is a string token or null, and send any token as the `page` query parameter (2048 characters at most) on the following request.